**`... has no git tag satisfying <range>`**

This Claude Code plugin dependency error means the dependency's repository contains no tag of the form `<name>--v*` that falls within the requested version range. There are two things to try. Check that the upstream project tags its releases with the `<name>--v*` convention, or relax the range declared for that dependency.